A regulatory writer has placebo response rates from four studies, a ten-column comparison and a chart that looks nice but says little. The report style guide for Anthropic's clinical-trial-forecast skill (anthropics/life-sciences GitHub repository) covers all three cases. Three or more comparable numbers go in a table, so the four rates do. Every table gets a short paragraph under it saying what each row contributes and why it carries the weight it does. A table wider than about 7 columns is split into two stacked tables so that it fits a page, which applies to the ten-column comparison. As for the chart, every figure caption must say in one sentence what to take from the figure, and a figure without a takeaway is dropped.